**How does Anthropic's Claude 5.5 webinar say to compare models on cost?**

By cost per task, which is what it costs a model to get one task done. Anthropic's on-demand webinar "Building with the Claude 5.5 Family" teaches this way of comparing models, and its subjects are Claude Opus 5.5 and Claude Sonnet 5.5. The comparison takes effort levels into account as well as model size. One case that the webinar specifically includes is a larger model running at lower effort set against a smaller model running at higher effort, with cost per task as the measure for both.